Azure MCP Server is a plugin listed on the Claude marketplace at claude.com/marketplace/plugins/azure-mcp-server. Its listing describes it in one line: "Provides Model Context Protocol (MCP) integration and tooling for Azure." MCP in the plugin's name stands for Model Context Protocol, and Azure names the services that the integration and tooling are for. The marketplace page carries an "Add to Claude" link.